A Python voicemail tool for a plumbing business wraps `json.loads` in a bare `try` and hopes that whatever parses is trustworthy. Structured outputs on the Claude API allow a firmer guard: parse only when `stop_reason` is `end_turn`. Any other value means the output might not match the schema, including `schema_enforcement_failed`, which models later than Claude 5.5 can return.

```python
import json
import anthropic

client = anthropic.Anthropic()

response = client.messages.create(
    model="claude-opus-5-6",
    max_tokens=1024,
    messages=[{"role": "user", "content": "Extract the name: Ana Ruiz has a leak."}],
    output_config={
        "format": {
            "type": "json_schema",
            "schema": {
                "type": "object",
                "properties": {"name": {"type": "string"}},
                "required": ["name"],
                "additionalProperties": False,
            },
        }
    },
)

if response.stop_reason == "end_turn":
    texts = [block.text for block in response.content if block.type == "text"]
    print(json.loads(texts[-1])["name"])
else:
    print(f"No usable output: {response.stop_reason}")
```

The JSON comes from the last `text` block. The `else` branch skips parsing and reports the stop reason.